**How to read the results of a Message Batch with the Anthropic Python SDK**

The Message Batches API processes large volumes of Messages requests asynchronously. In the Python SDK, the calls shown here sit under the beta namespace, `client.beta.messages.batches`. Reading a batch's output takes four steps.

1. Fetch the batch object with `client.beta.messages.batches.retrieve(batch_id)`. It exposes `id`, `processing_status`, `created_at`, `ended_at` and `expires_at`, which is enough to print a summary.
2. Confirm that `processing_status` equals `"ended"`. The Claude Cookbook batch example (published October 8, 2024) reads individual results only after this check passes.
3. Loop over `client.beta.messages.batches.results(batch_id)`. Every item has a `custom_id`, the label assigned to that request when the batch was created (for example `question-0`), and a `result` whose `type` reports how that request turned out.
4. For a succeeded request, pick out the text block by its type. The message content can begin with a thinking block, so the first block is not always the answer.

```python
import anthropic

client = anthropic.Anthropic()

def process_results(batch_id):
    batch = client.beta.messages.batches.retrieve(batch_id)
    print(f"Batch {batch.id}: {batch.processing_status}")
    print(f"Created: {batch.created_at}")
    print(f"Ended: {batch.ended_at}")
    print(f"Expires: {batch.expires_at}")

    if batch.processing_status == "ended":
        for result in client.beta.messages.batches.results(batch_id):
            print(f"Result for {result.custom_id}: {result.result.type}")
            if result.result.type == "succeeded":
                text = next(b.text for b in result.result.message.content if b.type == "text")
                print(f"Content: {text[:200]}...")
```

The Cookbook's requests name the model `claude-sonnet-5-5`, and its code uses this same `next(...)` expression to reach the text. The slice `text[:200]` prints a short preview of each answer next to the `custom_id` that identifies it.